A support lead reads an outage thread before her shift. One engineer wrote "Mitigated?", another wrote that it duplicates an older ticket, and this morning a colleague asked whether there was any news. She can't tell whether any of this changes how Claude will report the incident.

None of it does. The `ONCALL.md` policy in Anthropic's On-Call Kit has a rule called "No verdict is a verdict." It lists three things that leave Claude's report unchanged: "Mitigated?" with a question mark, "duplicate of INC-…", and an unparseable status line. The principle is that absent evidence never moves state.

The colleague's message has no effect either. Someone asking "any update?" is posing a question, not giving an update, so it does not reset the quiet clock, the measure of how long the thread has been silent.